**Getting the cheaper-variant verdict right**

Deciding which of two eval variants costs less requires real token counts and real prices. Guessing tokens from text length can flip the result, and a single flat rate ignores both the model each row used and its cache pricing. The reliable method records input, output, cache-read and cache-write tokens for every row and multiplies them by the rates of that row's own model. Those counts come from the `usage` block of each Claude API response.